**My understanding is that on the Claude API you pick one discount: either batch pricing or prompt caching. We send the same long reference text with thousands of overnight requests. Which should we choose?**

You can use both. The Message Batches API, which processes Messages requests asynchronously at 50 percent lower cost, supports prompt caching, where shared content is marked with `cache_control` so that requests can reuse it. The two pricing discounts can stack, giving greater savings together than either does alone. Caching can also cut the processing time of batch requests. One caveat applies to your estimates: cache hits inside a batch are best-effort, because the requests run asynchronously and concurrently, so some requests may miss the cache.